A chess-coaching app built on an earlier Claude model keeps a table of reasoning allowances: a small number of tokens for opening questions, a large one for endgame analysis. The developer is tired of tuning it and is evaluating newer models.

That table reflects extended thinking, the manual `budget_tokens` mode of earlier models. The newer approach is adaptive thinking, in which the model itself decides how much to think, steered by the effort parameter. On Claude Fable 5, Claude Fable 5.2, Claude Opus 5.6 and Claude Sonnet 5.6, adaptive thinking is always on. Claude Haiku 5.5 is listed as adaptive too, but without the "always on" label.

On any of the four always-on models, the app would drop hand-set token counts and use effort to influence how much thinking a question gets.